# How to add the scan-plugins action to a repository

`scan-plugins` is a composite GitHub Action in `anthropics/claude-plugins-community`. It runs a Claude-based policy and safety review of external plugin marketplace entries that have changed.

**Step 1: Create the workflow file.** The README's example is `.github/workflows/scan-plugins.yml`. It triggers on `pull_request` for paths matching `.claude-plugin/**` and runs on `ubuntu-latest`.

```yaml
name: Scan Plugins
on:
  pull_request:
    paths:
      - '.claude-plugin/**'

jobs:
  scan:
    runs-on: ubuntu-latest
    permissions:
      contents: read
      id-token: write   # only needed for the WIF auth path
    steps:
      - uses: actions/checkout@v4
        with:
          fetch-depth: 0
      - uses: anthropics/claude-plugins-community/.github/actions/scan-plugins@<PINNED-SHA>
        with:
          anthropic-api-key: ${{ secrets.ANTHROPIC_API_KEY }}
```

WIF stands for Workload Identity Federation. A workflow that uses a static key, like this one, does not need `id-token: write`.

**Step 2: Replace `<PINNED-SHA>` with a commit SHA.** The README's rule is "Always pin to a commit SHA, never `@main`." Guidance on pinning is in `validate-plugins/RELEASING.md`.

**Step 3: Pick one way to authenticate.** Supply either `anthropic-api-key` or the Workload Identity Federation inputs, and do not set both. When neither `anthropic-api-key` nor `anthropic-federation-rule-id` has a value, the scan is skipped as a graceful no-op.

**Step 4: Check the two location defaults.** The action reads the marketplace from `marketplace-path`, which is `.claude-plugin/marketplace.json` unless you change it. It decides which entries changed by comparing against `base-ref`, whose default is the PR base, the push `before` commit, or `origin/main`.